Ben, a QA lead, wants to know which claims about an agent sandboxing sample were checked on real systems, and with which version of the code.

The status table in the README of the `openshell-policy` quickstart (Anthropic's claude-quickstarts repository, Claude Managed Agents on NVIDIA OpenShell) splits the evidence across two machines.

On an Apple-silicon Mac with Docker Desktop and a containerized gateway, an earlier version of the code ran the demo against the Managed Agents API in `auto-within-ceiling` mode, and the kill switch on live sessions. Neither was run on Linux.

On Linux x86-64 with Docker Engine, the current code drove real sandboxes through `openshell sandbox exec`: proposals approved, rejected and left for a person with the real prover, plus the collector, `verify-sandbox` and `stop`. `make enforce-check` also ran there, over plain HTTP because that network intercepts TLS; it was not run on the Mac.